Suppose you turned on Claude Code's Bash sandbox and want the program to stop at launch if that isolation is missing. An unsupported platform or a failed dependency check can each keep the sandbox from starting. The key that turns either condition into a startup error is `sandbox.failIfUnavailable`. It takes `true` or `false`, is `false` by default, and acts only when `sandbox.enabled` is `true`. Don't count on the exit in an Anthropic-hosted environment, where Claude Code can still launch with the key on and run its commands without the sandbox.

```json
{ "sandbox": { "enabled": true, "failIfUnavailable": true } }
```